Priya runs marketing for a small fitness app. Her team already sends messages through OneSignal, and she wants to know whether Claude can work with that platform directly instead of her copying information back and forth.

The Claude marketplace on claude.com lists a connector called OneSignal. Its listing describes it as "Agentic access to OneSignal's customer engagement platform for messaging, users, and analytics." The connector is provided as the OneSignal MCP server, the server through which an AI agent reaches the platform and calls its tools.

That description covers the three areas Priya cares about: the messages she sends, the users who receive them, and the analytics about both. To set it up, she opens the OneSignal listing in the marketplace and selects "Add to Claude," which opens in a new tab.